Marcus coaches a recreational running club. He typed "make a training plan for my group" into Claude and got a schedule built for experienced marathoners, which would have injured half his members.

Nothing in his prompt told Claude who the runners were. A prompt for Claude should contain as much context as possible, and Marcus had supplied almost none. A fuller version could read: "My group is twelve adults, mostly in their forties and fifties, who currently run about two miles three times a week. They want to finish a 10K in ten weeks. We meet Tuesdays, Thursdays and Saturdays. Write a week-by-week plan." Loading the prompt with this kind of background is one of Anthropic's principles for crafting prompts, since Claude gives its best work when instructions are clear and specific.